Kofi's research lab stores its simulation code on GitLab. To get remote help with a refactor, he had been copying files into chat windows one by one, since he knew his host wasn't GitHub.

Claude Code cloud sessions offer a better route. Although cloning in Anthropic-hosted environments requires GitHub, a GitLab, Bitbucket, or other non-GitHub repository can be sent to a cloud session as a local bundle. Kofi sets the `CCR_FORCE_BUNDLE=1` environment variable and starts the session from his terminal:

```bash
CCR_FORCE_BUNDLE=1 claude --cloud
```

The trade-off matters: the session can't push results back to the GitLab remote. Pull request creation also requires GitHub, so he won't get one from this session. Kofi should plan on bringing the finished changes into GitLab himself instead of expecting a pushed branch.